The operations manager of an online shop tells her developer that a human should get to say yes before certain automated browser actions go ahead. The Anthropic SDK's browser toolset has a place for that: a `confirm` hook, which asks a person before a tool runs. The developer passes the hook as the toolset's `confirm` option, in the same place where the URL policy goes. The URL policy is the rule that decides which addresses the model may visit.

In the Browser Toolset Quickstart in anthropics/claude-quickstarts, that place is where `run.py` or `run.ts` hands its example policy to the toolset. The quickstart's example driver, which implements `navigate`, `read_page`, `left_click`, `get_page_text` and `wait`, enables no tool that needs a `confirm` hook.